**Q: Which product names can I filter on when pulling skill usage? I only care about Claude Code, but I'd like the whole list.**

On the Claude API's Get Skill Usage endpoint, a `product` filter takes one of five values: `chat_cowork_unified`, `chat`, `claude_code`, `cowork` or `office_agent`. For Claude Code alone, send this:

```http
GET /v1/organizations/analytics/skills?date=2026-03-10&filter[]=product:claude_code
```

One value is conditional: `chat_cowork_unified` is accepted only where Chat and Cowork unified is available, so don't assume it works everywhere. To cover several products, repeat `filter[]` once for each value, and the entries combine as OR. The endpoint is for organizations on a Claude Enterprise plan and needs an API key with the `read:analytics` scope.